**Q: In a script with no TTY, does `ant apply` hang at its prompt? And it only touches the files I list, correct?**

It doesn't hang, and the second assumption is wrong. Without a terminal, such as in a coding agent's shell, the Anthropic CLI's `ant apply` (`ant` 2.18.0 or later) prints its plan and exits. It applies only when `--yes` is passed.

That flag stands for approval of the plan, and the plan also covers whatever `claude-lock.json` (the file recording resource IDs) already tracks. Claude Managed Agents resources beyond the files you named can therefore be created or changed. A coding agent should show the user the `--dry-run` plan, add `--yes` only after the user agrees, stop and ask if files it didn't write are affected, and never add `--force` or `--prune` on its own.